# Decision guide: a `400` or `403` from the Datadog API

The Datadog endpoint reference in the `datadog-api` skill of Anthropic's claude-tag-plugins repository gives a different starting point for each of these two status codes.

## If the response is `400`, inspect the body's shape

Check whether the request lacks the JSON:API envelope or includes it where it doesn't belong. The envelope is an outer `data` key around the payload. The reference names two shapes:

| Endpoints | Shape |
|---|---|
| v2 collection endpoints (incidents, users, downtime, notebooks, spans) | `{"data": {"type": "...", "attributes": {...}}}`, or `{"data": [...]}` on lists |
| v2 logs search and events search | flat `{"filter": ..., "page": ...}` |

A bare `filter` object sent to span search is missing its envelope. A logs search wrapped in `data` is over-including it.

## If the response is `403`, inspect the application key

An application key, sent in the `DD-APPLICATION-KEY` header, inherits the role of the user who created it. Call `GET /api/v2/current_user` to see whose key it is. To look at accounts more widely, `GET /api/v2/users/{id}` returns one user, and `GET /api/v2/users` lists them with `page[size]`, `page[number]`, `sort`, `filter` and `filter[status]`.

Then test the three common causes:

1. Does the key belong to a read-only user while the request tries to mutate something?
2. Is an org-scoped key being used in the wrong org?
3. Does the key lack a needed RBAC (role-based access control) permission, namely `logs_read_data`, `monitors_write` or `incidents_read`?